**`GET /rest/api/3/issue/{keyOrId}` and its subpaths**

`GET /rest/api/3/issue/{keyOrId}` reads one Jira Cloud issue and accepts the parameters `fields`, `expand` and `properties`. The `jira-api` skill in Anthropic's anthropics/claude-tag-plugins repository lists these paths beneath it:

```
GET            /rest/api/3/issue/{keyOrId}/changelog
GET            /rest/api/3/issue/{keyOrId}/properties
GET/PUT/DELETE /rest/api/3/issue/{keyOrId}/properties/{key}
```

The changelog is the issue's paged history, an alternative to `expand=changelog`. Entity properties are arbitrary JSON attached to the issue: `/properties` lists them, and `/properties/{key}` reads, writes or deletes one.